Claude for Foundation Models works with models from the Opus, Sonnet and Haiku lines, among others. The beta Swift package, which brings Claude into Apple's Foundation Models framework, supports these:

- Opus: `claude-opus-5-6`, `claude-opus-5-5`, `claude-opus-5`, `claude-opus-4-8`, `claude-opus-4-7`, `claude-opus-4-6` and `claude-opus-4-5-20251101`
- Sonnet: `claude-sonnet-5-6`, `claude-sonnet-5-5`, `claude-sonnet-5` and `claude-sonnet-4-6`
- Haiku: `claude-haiku-5-5` and `claude-haiku-4-5-20251001`

Fable and Mythos models are supported as well.